The `headers:` map is an optional entry on Claude apps gateway upstreams, added in version 2.1.277 of Claude Code. It sends static headers to a proxy that the gateway's operator runs in front of a provider. Because `headers:` is optional, an upstream does not have to include it; it serves the case where such an operator-run proxy sits before the provider.